Looking at the vendor comparison that Claude just created, Fenna is disappointed. She chairs her apartment building's board, and the table of roofing bids shown in the chat looks bare, with no colors to guide the eye and no comments on the worrying terms. She is about to ask Claude to redo it. The step she has missed is downloading the file. When Claude creates a comparison spreadsheet, the chat preview shows only the basic structure. The Excel file has the proper formatting, color-coding for easy scanning, and notes in cells that highlight concerns. Fenna should download the spreadsheet and open it to see the complete comparison before she judges the result or takes it to the board meeting.